**`BetaManagedAgentsMemoryStore` as the update response**

`BetaManagedAgentsMemoryStore` is the object that the Claude API's beta Update a Memory Store endpoint (`POST /v1/memory_stores/{memory_store_id}`) returns. It represents a memory store, a named container for agent memories. The example 200 response has eight fields, with `type` set to `"memory_store"`:

```json
{
  "id": "id",
  "archived_at": "2019-12-27T18:11:19.117Z",
  "created_at": "2019-12-27T18:11:19.117Z",
  "description": "description",
  "metadata": {
    "foo": "string"
  },
  "name": "name",
  "type": "memory_store",
  "updated_at": "2019-12-27T18:11:19.117Z"
}
```